Grace, a paralegal who keeps the files for an AI governance team, has two years of assessments in one folder. She wonders whether each weekly check rereads everything, and what happens in a week when nobody saved anything.

The policy-monitor skill in the ai-governance-legal plugin, part of Anthropic's claude-for-legal repository, sets the scope of a sweep from the `Last policy sweep` date in the `## Outputs` section of its config. Only output files dated after that date are scanned. When no date is recorded, Claude is told to scan all files and note "First sweep — scanning all outputs." For an empty folder or a quiet week, the skill supplies this message:

> "No new outputs since [last sweep date]. AI policy appears current with recent practice. Next scheduled sweep: [date]."